# Inherited or its own? Sorting what an added MCP tunnel host needs

Everything that goes onto a Docker Compose host joining a Claude Enterprise MCP tunnel falls into one of three groups. The reference point is the first host, which is the host set up first. It ran the setup component unless you use your own server certificate.

## Inherited from the first host

The added host uses the first host's server certificate and certificate authority (CA). Four items are copied across:

- `docker-compose.yaml`
- `config/`
- `data/tls.crt`
- `data/tls.key`

The two TLS files then get owner `65532` and mode `0600`, and any transfer copy is deleted.

The `.env` file is created on the added host, but its values come from the first host's file:

| Variable | Form |
|---|---|
| `TUNNEL_ID` | `tnl_01...` |
| `TUNNEL_DOMAIN` | `abc123.tunnel.anthropic.com` |
| `PROXY_IMAGE` | `us-docker.pkg.dev/anthropic-public-registry/images/tunnel-gateway@<gateway-digest>` |
| `TUNNEL_CLIENT_IMAGE` | `us-docker.pkg.dev/anthropic-public-registry/images/tunnel-client@<client-digest>` |

## Obtained for this host

The connect token isn't among the copied items. Ask an Owner (Owner or Primary Owner) for one named for the added host, and store it in `data/connect-token` from the deployment directory.

## Not run on this host

Setup isn't run on an added host, and renewal isn't scheduled there.

## What stays inherited over time

The certificate's issuer decides the ongoing work. When setup issues it, only the first host renews it, about every 60 days, and each new certificate is copied to every added host. When you issue it, you renew your server certificate on each host.